An administrator of an internal web tool has a wish list of improvements, but the one person who knew the code is gone. Something similar happened to the nightly test management module of Skyline, the MacCoss Lab's protein analysis software. The module was coded in Java as part of the LabKey Server scientific data web portal, and Brendan MacLean had stopped adding features three years earlier, after losing the developer who maintained it. Documentation came first: a skilled LabKey developer created setup documentation using Claude Code. MacLean then spent less than a day adding features he had wanted for years and updating the page layout with CSS, something he had only ever employed designers to produce.